The switch window for a Sign in with Claude (beta) app is the period of up to 2 minutes between changing to RS256 in the Claude Console and the change taking effect. An ID token issued in that period might be signed with ES256 or with RS256. Apps that are able to accept both algorithms should do so. Where a library accepts just one, a sign-in during the window might be rejected.